Token Weather, a Claude Code mod that draws a live context window forecast above the prompt, has no dependencies and carries no third-party notices. It is shared as-is as part of claude-code-playground, the anthropics/claude-code-playground repository on GitHub. The mod is not an official Anthropic product, and no support or maintenance is implied. Its README points readers to the repository's root README and LICENSE.